**Q: How do I make Claude Code use Opus every time without typing a flag? Where does it go in the settings JSON?**

Add a top-level `model` field to your settings file, alongside keys such as `permissions`:

```json
{
    "permissions": {
        "allow": ["Bash(npm run lint)"]
    },
    "model": "opus"
}
```

The value can be an alias like `opus` or a model name. Higher-priority methods still override this setting: `/model` during a session, the `--model` flag at startup, and the `ANTHROPIC_MODEL` environment variable. Spell the value carefully, because Claude Code doesn't reject a mistyped `model` setting at startup and the error surfaces on the first request.